The `/ip-legal:fto-triage` skill in Anthropic's claude-for-legal ip-legal plugin produces a memo on patents that might block a product, and it treats that memo as a privileged research document. For that reason, its list of things it does not do includes quoting its outputs to counterparties or to non-privileged audiences. The freedom-to-operate triage is not material to be repeated to the other side.